Anthropic's workload-measurement method for Claude has four steps:

1. Take a few tasks from production logs, weighted like real traffic, write outcome checks (tests pass, ticket closed, row count correct), and record cost per task beside the score.
2. Baseline model tiers across effort levels, not only the default, and plot score against spend.
3. If effort can't close a gap in the curve, add the fitting multimodel strategy and re-run the suite.
4. Shadow the winner on a traffic slice before cutover, and keep the suite running.

A multimodel configuration has to beat the single model's whole curve.